**Q: Getting a 400 when archiving a service account in the Claude API. The ID is right. Why?**

Check your federation rules. The Claude API rejects `POST /v1/organizations/service_accounts/{service_account_id}/archive` with HTTP 400 if any live federation rule still targets that service account. "Live" here means that the rule has not been archived, and a single such rule is enough to block the request.

For each live rule that points at the service account, you have two fixes: archive the rule, or change its target to another service account. As an example, if a rule targets `ci-deploy-bot` and you still need that rule, retarget it to a different service account. If you no longer need it, archive it. Once no non-archived rule targets `ci-deploy-bot`, send the archive request again.